**The final value-and-citation check in Claude field extraction**

The value-and-citation check closes the parsing of a prompted one-line-per-field answer, in which Claude writes "field: value" lines and cites a document for each. It is needed because the Claude API guarantees neither a value nor a citation for any field. In this Python code, `values` and `citations` are dictionaries the parser has built, keyed by field name:

```python
incomplete = [
    name for name in ["grass_color", "sky_color"]
    if not values.get(name) or not citations.get(name)
]
```

A field passes only with a value and one or more citations.